Thousands of classified ads pass through a categorizer every day. Each call holds the same long category taxonomy followed by one ad that is never sent again. The developer plans to flip the single request-wide switch for reuse.

For this prompt shape, automatic caching on the Claude API (the top-level `cache_control` field) is a pure surcharge. Its breakpoint lands on the last cacheable block, after the unique ad, so each request pays the cache write premium on bytes that are never read back. The same happens with retrieved rows, per-request context or a one-off question at the end of a prompt.

An explicit marker where the shared portion ends fixes it:

```json
"system": [
  {"type": "text", "text": "<category taxonomy>", "cache_control": {"type": "ephemeral"}}
]
```

The ad goes in `messages`, after the breakpoint and without a marker, and the top-level field stays out of the request.